A technical lead at a Chicago marketing agency would like the model behind her team's assistant to run in the United States, but the deployment she is creating in Microsoft Foundry offers only a global choice.

The hosting option explains it. When Claude Desktop on third-party (3P), the mode that sends inference to a configured provider, uses Microsoft Foundry, residency is set by the hosting option and deployment type selected when deploying the model:

- **Hosted on Azure** offers Global Standard, which may run inference in any available region, and US Data Zone Standard, which keeps inference within the United States.
- **Hosted on Anthropic** offers Global Standard only.

She had selected Hosted on Anthropic, so she needs a Hosted on Azure deployment of type US Data Zone Standard. Conversation history is a separate matter: it is stored on the user's device, and on the remote host for SSH remote sessions.